# Choosing between `/code-review` and `/code-review ultra` in Claude Code

Claude Code has two commands for examining code, and they belong to different stages of a workflow. `/code-review` is the local review. `/code-review ultra` starts ultrareview, a deep multi-agent review that is in research preview, so its pricing and availability may change.

| Your situation | Choose |
| - | - |
| You are still iterating and want quick feedback | `/code-review` |
| A teammate's pull request is waiting for your approval | `/code-review`, passing the PR number |
| A substantial change is about to merge and you want confidence in it | `/code-review ultra` |
| You suspect a local review could miss something | `/code-review ultra` |

**What are you reviewing?** The local command accepts four kinds of target: your working diff, a pull request, a branch, or a path. Ultrareview accepts your working diff or a pull request. A review aimed at a path therefore calls for `/code-review`.

**What will it cost?** A local review counts toward your normal usage. An ultrareview costs roughly $5 to $25 once any free runs are spent, depending on the size of the change. Pro, Max, and Ultra accounts get three free runs, once, with no refresh; Team and Enterprise plans get none. Paid reviews need usage credits turned on.

**Can you run ultrareview at all?** It requires a claude.ai sign-in. Team and Enterprise plans also need Claude Code v2.1.321 or later, access to cloud sessions, and usage credits turned on. On Amazon Bedrock, Google Cloud's Agent Platform, and Microsoft Foundry it isn't available, and `/code-review ultra` runs a local review there. Organizations with Zero Data Retention, the HIPAA configuration, customer-managed encryption keys, or the **Allow self-hosted environments** setting turned on can't run it either.